Priya has inherited a Linux bot that joins Zoom meetings to transcribe them, and she wants to know how patient it is out of the box before she changes anything. The Meeting SDK Bot (Linux) guide in the partner-built Zoom plugin, part of the anthropics/knowledge-work-plugins repository, lists four tunable retry parameters with defaults.

Two govern joining. `join_retry_attempts` defaults to 5, and `join_retry_interval_ms` defaults to 60000, which is one minute between tries. Two govern reconnecting after a mid-meeting network failure. `reconnect_max_attempts` defaults to 3, and `reconnect_base_delay_ms` defaults to 2000, an initial wait of two seconds.

```cpp
struct BotConfig {
    int join_retry_attempts = 5;
    int join_retry_interval_ms = 60000;
    int reconnect_max_attempts = 3;
    int reconnect_base_delay_ms = 2000;
};
```

Unless Priya overrides these values, her bot makes at most five join attempts, spaced a minute apart.